Who does what when a team wants `ant` CLI access under individual identities on a self-hosted Claude Managed Agents server? The administrator goes first, creating an application registration in the identity provider and recording it in that provider's entry under `auth.issuers`, followed by a restart of the servers. Every developer then performs two personal steps, a login and directing `ant` to the server's URL. These two administrator steps and two developer steps make up the setup for terminal login.